**An unreadable credential store leaves MCP sign-ins intact in Claude Code**

Claude Code keeps sign-ins for OAuth MCP servers in a credential store. When it can't read that store, a request to the server doesn't run, but nothing that was saved is altered. A new sign-in is therefore not the first step: retry after the store becomes readable, and authenticate only if the server requests it at that point. The error for this situation begins `Couldn't read the stored credentials for MCP server "<name>", so the request didn't run.`